**Worked example: getting the Daily brief bot to reach Slack**

Suppose a developer clones anthropics/claude-quickstarts, opens `managed-agents/daily-brief` and asks Claude to get the project working. The quickstart's CLAUDE.md prescribes how Claude should proceed.

The first instruction is to invoke `/claude-api`. Doing so loads the Managed Agents reference, which covers deployments, memory stores, vaults, webhooks and permission policies. Claude is told to treat that reference as the source of truth for every field it edits and not to guess at field names.

The second is to walk the README's Quickstart in sequence: the Slack app via the one-click link along with its bot token, a read-only GitHub token, `.env`, `agents/setup.sh`, `preferences.md` together with `scripts/seed-preferences.sh`, `scripts/run.sh`, and finally unpausing the deployment.

Imagine that the `scripts/run.sh` step reveals the Slack error `not_authed`. Two explanations fit. The vault of credentials may be unattached, which shows as an empty `vault_ids` in `deployment.md`, or the credential's `allowed_hosts` may omit `slack.com`. In this example `vault_ids` turns out to be empty, so the remedy is to re-run the setup script and check again:

```
agents/setup.sh
scripts/run.sh
```

Now suppose the second attempt returns `not_in_channel`. This error needs no file edit, since the fix is to invite the bot to the channel. Had the response been `invalid_auth`, the token itself would have been wrong. With the manual run succeeding, only the last step remains, which is to unpause the deployment.